# Deleting a Message Batch in the Claude API

The Message Batches API of the Claude API includes an operation for removing a Message Batch. It uses the HTTP method `DELETE` on the path `/v1/messages/batches/{message_batch_id}`, and it applies only to a batch that has finished processing.

## Identifying the batch

The portion of the path in braces is the endpoint's single path parameter. `message_batch_id` is a string that holds the ID of the Message Batch, such as `msgbatch_013Zva2CMHLNnXjNJJKqJ2EF`.

## Optional headers

Three headers are defined for this endpoint, and each one is optional:

| Header | Type |
|---|---|
| `anthropic-version` | string |
| `anthropic-beta` | array of AnthropicBeta values |
| `anthropic-workspace-id` | string |

Only `anthropic-beta` is an array. The other two carry a single string.

## The response

In the beta API reference, the return value is a `BetaDeletedMessageBatch` object. An example response with HTTP status 200 looks like this:

```json
{
  "id": "msgbatch_013Zva2CMHLNnXjNJJKqJ2EF",
  "message_batch_id": "msgbatch_013Zva2CMHLNnXjNJJKqJ2EF",
  "type": "message_batch_deleted"
}
```

In this example the batch's ID appears twice, under `id` and under `message_batch_id`, while `type` has the value `message_batch_deleted`.

## Review questions

1. Which method and path remove a Message Batch? `DELETE /v1/messages/batches/{message_batch_id}`.
2. What state must the batch be in? It must have finished processing.
3. How many of the three listed headers are required? None of them.